The two diagnostics gap tasks in the support-desk as-tool run of Anthropic's single-agent-loop-kit are eval tasks that the plan proposed for cases `evals/golden.jsonl` did not cover. In one, the customer gives the serial number on a second turn. In the other, the serial number does not exist. By agreement, neither was added to the eval in the run of 2026-10-09. After the person decided to keep `diagnostics` called as a tool, the plan still listed both tasks as left open.